**Q: In the single-agent-loop-kit's contributing template, can any team tweak the system prompt if their skill needs it?**

No. In `skill/templates/CONTRIBUTING-skills.md` from anthropics/single-agent-loop-kit, the system prompt is owned by the central agent team, and the ownership table adds, "Nobody else edits it." The central agent team is the group responsible for the agent's end-to-end quality. It owns two other things as well. One is the shared end-to-end eval, which has to be run before a skill is ready for review. The other is the review of new skills, tools and evals. A domain team that wants different wording in the system prompt has to open a request with the central team.